**How the listener-creator skill handles a request**

The listener-creator skill in Anthropic's email-agent demo (claude-agent-sdk-demos repository) gives Claude a procedure for when a user asks for an email listener. If the intent is unclear, Claude asks clarifying questions about the sender, keywords, the action to take and the urgency. It picks the event type, usually `email_received`. It creates the TypeScript file in `agent/custom_scripts/listeners/` with the Write tool, including proper imports, a descriptive config, early filtering and suitable context method calls. Claude then returns a listener reference and confirms with the user that the listener matches their intent.